**Humantic AI plugin for Claude: what's in it?**

The plugin includes one connector and seven skills. The connector is named Humantic AI and connects to `mcp.humantic.ai`. The seven sales skills, which use that connection to Humantic AI, are:

- `buyer-read`
- `buying-committee`
- `expansion-play`
- `meeting-prep`
- `prospecting`
- `pursuit-plan`
- `sales-email`

Humantic AI, Inc. makes the plugin, and its Claude marketplace listing says the connection serves account research, people research, buyer signals and personalized email.